# Readiness checklist: four questions before adopting Managed Agents webhooks

**1. Does the feature run where the application runs?** Webhooks in Claude Managed Agents are in beta on two platforms, the Claude API and Claude Platform on AWS. The beta header is `managed-agents-2026-04-01`. The feature is not eligible for zero data retention (ZDR), except for self-hosted Managed Agents under Legacy ZDR. Sessions are stateful resources, and their transcripts persist until you delete them.

**2. Is the agent's model supported?** Check it against this list:

- Fable: `claude-fable-5-2`, `claude-fable-5-1`, `claude-fable-5`
- Mythos: `claude-mythos-5-2`, `claude-mythos-5-1`, `claude-mythos-5`, `claude-mythos-preview`
- Opus: `claude-opus-5-6`, `claude-opus-5-5`, `claude-opus-5`, `claude-opus-4-8`, `claude-opus-4-7`, `claude-opus-4-6`, `claude-opus-4-5-20251101`
- Sonnet: `claude-sonnet-5-6`, `claude-sonnet-5-5`, `claude-sonnet-5`, `claude-sonnet-4-6`
- Haiku: `claude-haiku-5-5`, `claude-haiku-4-5-20251001`

**3. Is the need a notification or a live exchange?** A session is a long-running interaction, and most of its real-time traffic travels over the SSE event stream. Webhooks serve a different purpose: they announce major state changes so that the application does not have to poll. Event families include sessions, vaults, vault credentials, agents, deployments, deployment runs and environments. A chat window that follows an agent moment by moment belongs on the stream, while a back-office job that reacts when a deployment pauses fits a webhook.

**4. Can the receiver call the API?** A delivery carries the event's `type` and `id` and leaves out the full object. Any handler that needs the details has to fetch the object with a `GET` call, so plan for the receiving service to make API requests of its own. This arrangement keeps every delivery small, and it means that a retried delivery cannot hand the application stale data.